**Defaults for `confirm:yes` and `confirm:no` before Claude Code v2.1.280**

`confirm:yes` and `confirm:no`, the Claude Code keybinding actions that confirm and decline in dialogs, each had an extra default before v2.1.280: `y` for the first and `n` for the second. A `keybindings.json` generated by the `/keybindings` command on one of those earlier versions lists both letter bindings. They remain in effect until those two lines are deleted from the file.